**What does `instructions` on a deployment's memory store do? Any length cap?**

In the Anthropic Terraform provider's `anthropic_beta_deployment` data source, `resources.memory_store.instructions` is guidance for the agent on how to use that particular memory store. It is per-attachment, meaning the text belongs to that attachment of the store. The text is rendered into the memory section of the system prompt, which is how it reaches the agent. There is a cap: the maximum is 4096 characters. The attribute is a read-only string in this data source, listed beside `access` and `memory_store_id` on each `resources.memory_store` entry.